**`jti`, `nbf` and the other base claims of a Claude ID token**

`jti` is a unique ID for the ID token, and `nbf` is the time before which the token isn't valid. They sit beside `iat` (issue time), `exp` (expiry time), `aud` (the app's client ID), and `iss`, which is `https://identity.anthropic.com/users`. In signing in with Claude, a Beta Service, the ID token is a signed JWT that must be validated before its claims are used. A token obtained through a refresh has fewer claims than one from a sign-in.